**Q: My steps are in Fitbit and my sleep is in Samsung Health. How would the Claude app on my Android phone see either of them?**

It reads them through Health Connect, Android's centralized platform for health and fitness data. Health Connect gathers information from fitness apps and wearables, such as Fitbit, Samsung Health and Google Fit, into a single, secure location. Because Claude for Android gets its health data from there, it can see data from any app you've connected to Health Connect, once you grant permission. In your case, connect both Fitbit and Samsung Health to Health Connect.

Claude's health features are in beta on Pro, Max and Ultra plans only, require Android 14 or later, and are limited to users in the US.